**How to create a WIF service account and give it a workspace (Claude Admin API, Python SDK)**

In Workload Identity Federation (WIF) on Claude Platform, a federated token acts as a service account, a non-human identity whose ID begins with `svac_`. These steps assume an OAuth token with the `org:admin` scope in `ANTHROPIC_AUTH_TOKEN`.

1. Create the account, setting `organization_role` to `developer`.

```python
client = anthropic.Anthropic()

service_account = client.organization.service_accounts.create(
    name="inference-worker", organization_role="developer"
)

print(f"id: {service_account.id}")
print(f"name: {service_account.name}")
```

2. Keep the ID from the response. The endpoint answers with the new object, and the fields below are among those it contains:

```json
{
  "id": "svac_...",
  "name": "inference-worker",
  "organization_role": "developer",
  "created_at": "...",
  "type": "service_account",
  "...": "..."
}
```

3. Decide where the account needs to work. Federated tokens can act in a workspace only after their service account is a member of it. The organization's default workspace needs no action, because every service account is implicitly a member there.

4. For any other workspace, add an explicit membership. The path is `/v1/organizations/service_accounts/{service_account_id}/workspaces`. It accepts `GET` to view memberships and `POST` to add one. To remove one, send `DELETE` to the same path with the workspace appended, `.../workspaces/{workspace_id}`.

5. To check or change the account later, call `/v1/organizations/service_accounts/{service_account_id}`, where `GET` reads and `POST` updates. Federation issuers, which register OIDC identity providers, follow the same convention at `/v1/organizations/federation_issuers/{issuer_id}`.